**Q: I'm on a Team plan and remember approving my organization's settings in Claude Code before they took effect. That prompt is gone. Are the settings still being applied?**

Yes, the missing prompt was a deliberate change. Claude Code 2.1.316, released October 31, 2026, changed server-managed settings for Team and Enterprise logins. Server-managed settings are your organization's settings that Claude Code fetches from Anthropic's API, and from that version they began to apply without an approval prompt. The same change covered stored copies: a stored copy of the settings that doesn't verify is refused. Both parts were described for Team and Enterprise logins, which includes your case.